**Where on the client object does Claude's tool runner live? I was looking directly under messages.**

Go through the beta namespace first. The tool runner, which executes your tools when Claude calls them and returns the results automatically, is a beta feature, and the SDKs expose it on beta messages. The path is the same idea everywhere, spelled in each language's style:

```java
// Java
client.beta().messages().toolRunner(...)
```

```php
// PHP
$client->beta->messages->toolRunner(...)
```

```ruby
# Ruby
client.beta.messages.tool_runner(...)
```

Watch the casing when you move between languages: Java and PHP use camelCase `toolRunner`, while Ruby uses snake_case `tool_runner`. Java also reaches `beta()` and `messages()` through method calls, whereas PHP accesses `beta` and `messages` as properties.